**Q: We're writing up the stack for a new Go project that talks to Claude. What should I list as the client library and toolchain minimum?**

List the Anthropic Go SDK as the client library and Go 1.25+ as the toolchain. The SDK is Anthropic's library for reaching the Claude API from applications written in Go.

Two design choices are worth noting in the write-up. The first is context-based cancellation: calls such as `client.Messages.New` take a Go `context` as their first argument. The second is functional options: configuration is passed as option values, as in this client setup.

```go
client := anthropic.NewClient(
	option.WithAPIKey("my-anthropic-api-key"),
)
```

Developer machines and CI images both need Go 1.25 or a later release to meet the library's requirement.